**Q: I've used regulatory-legal for a while and the bracketed tags clutter my output. Can customize strip them out? And is there any limit on how low I set materiality?**

The tags are meant to stay. The customize skill in the regulatory-legal plugin, from Anthropic's claude-for-legal repository, treats three things as load-bearing guardrails that Claude is told not to remove: `[verify]` tags on cited regulations, source attribution on feed pulls, and the `[review]` flag on gap triage.

The materiality threshold, which filters what `/reg-feed-watcher` reports, is different. You can adjust it through `/regulatory-legal:customize`. However, the skill instructs Claude to warn you if you are lowering it toward the point where the digest becomes noise.